Fitting forty teachers into a weekly timetable takes Claude Sonnet 5.6 a while, and the vice principals who use the scheduling tool want a status line that says which part of the puzzle is in hand. The developer tried feeding the line from reasoning summaries, but it stayed empty until there was nothing left to wait for.

Thinking titles are the Claude API option for this. With `display: "summarized"`, Claude Opus 5.6 and Claude Sonnet 5.6 send a block's summary only when its reasoning is finished, too late for live status. Requesting `display: "titles"` in place of summaries shows what Claude is working on while it thinks.

In the stream, each `thinking_delta` event that has text carries one title. The tool writes that text to the status line whenever it arrives and leaves the line alone when an event's `thinking` string is empty.